An administrator who types `Warn` and intends only a warning gets the stricter behavior: Claude Desktop stops SSH Code sessions on hosts where the organization's sandbox can't start. Every non-empty value other than lower-case `refuse` or `warn` is treated as `refuse` for the `sshHostSandboxUnavailable` key. Fixing the capitalization changes the key's value, and a change to this key can be expected to make Claude Desktop ask users for a restart, even people who never open an SSH session.